After her administrator connected the company's monitoring backend to the Claude Console, Ayumi noticed every request seemed to be logged twice under the name `anthropic.messages.create`. She suspected her service was retrying.

The two entries are separate OpenTelemetry spans for one request. One comes from the Claude SDK inside her process, and the other comes from the Claude API, delivered through the Console telemetry destination. They share a name, so she should separate them by span kind or by service:

- The SDK span has kind CLIENT and carries her own `service.name`.
- The API span has kind SERVER and has `service.name` set to `claude-platform`.

Both carry the same `anthropic.request.id`, so grouping by that attribute confirms that a pair belongs to a single request. SDK spans and API spans are both in beta, and API spans are emitted only on the Claude API.